Zeros in the performance columns of a `/claude-api build-eval` report can appear when the runner never recorded the fields that the full viewer expects. Its default columns match exact key names on each results row: `latency_s`, `tool_calls`, `web_searches`, and a `usage` object containing `input_tokens`, `output_tokens`, `cache_read_input_tokens` and `cache_creation_input_tokens`. An eval of a Claude app that measures something else per case can name its own columns by adding a `perf_fields` list to `_state.json`, the eval's state file.